Suppose a team runs its application on Claude Sonnet 5.5 and wants to read about what changed in Claude Sonnet 5.6 before switching. The changes between those two versions have a dedicated page in the Claude Platform documentation, found at https://platform.claude.com/docs/en/models/sonnet-5-6/whats-new-sonnet-5-6. Anthropic titles it "What's new in Claude Sonnet 5.6," and its subject is the set of changes from Claude Sonnet 5.5.